`terraform destroy` with five `-target` flags removes Anthropic's grants, and nothing more, from a Google Cloud customer-owned bucket in Enterprise Frontier Safeguards (EFS, in beta). Run it only once your Anthropic account team confirms that Anthropic has stopped using the bucket, and substitute your last apply's values. Check that the plan adds nothing, changes nothing and destroys only `google_storage_bucket_iam_member` resources.

```bash
terraform destroy \
  -target=google_storage_bucket_iam_member.object \
  -target=google_storage_bucket_iam_member.list \
  -target=google_storage_bucket_iam_member.bucket \
  -target=google_storage_bucket_iam_member.review_object \
  -target=google_storage_bucket_iam_member.review_bucket \
  -var "project_id=acme-claude-storage" \
  -var "project_number=123456789012" \
  -var "organization_id=8a3f2c1e-5b7d-4e9a-a1c6-2f4e8d0b7c35" \
  -var "bucket_name=acme-claude-retention" \
  -var "region=us-east5"
```